**Q: Our quality manager is sharp. My understanding is that the root-cause-capa skill in Claude for Manufacturing isn't supposed to just look at a data file and declare that a process "was drifting". Have I got that right?**

Yes. The skill requires every pattern check to be calculated in code: control limits, group comparisons and run rules are computed first, and Claude is then told to state the result in plain language. The skill says this is not a stylistic preference. A quality manager has their own control chart, and a drift claim is exactly what they will test first. If the claim came from eyeballing a file, disagrees with their chart and has no arithmetic behind it, the skill regards that as the fastest available way to lose their trust.